Rocket, the Claude-based website generator at Rocket.new, is compared with traditional agencies on cost and time in Anthropic's case study of the company. According to the study, Rocket can generate a website in roughly 15 minutes for about $200. A comparable project might cost around $20,000 through a traditional agency and take a month to deliver. Both prices and the 15-minute figure are given as approximations.